**Q: What does a Messages API request to a server behind an Anthropic MCP tunnel look like?**

It carries the `anthropic-beta: mcp-client-2025-11-20` header, an `mcp_servers` entry with the URL, and an `mcp_toolset` entry in `tools` naming that server. The host is `<subdomain>.<tunnel-domain>`, and the path is whatever the upstream serves (`/mcp` for FastMCP). Use an API key for the workspace where the tunnel was created. The `/create-docker-mcp-tunnel` command gives this example for its `echo` route:

```bash
curl https://api.anthropic.com/v1/messages \
  -H "Content-Type: application/json" \
  -H "x-api-key: $ANTHROPIC_API_KEY" \
  -H "anthropic-version: 2023-06-01" \
  -H "anthropic-beta: mcp-client-2025-11-20" \
  -d "{
    \"model\": \"claude-opus-4-7\",
    \"max_tokens\": 1024,
    \"mcp_servers\": [{\"type\": \"url\", \"name\": \"echo\", \"url\": \"https://echo.${TUNNEL_DOMAIN}/mcp\"}],
    \"tools\": [{\"type\": \"mcp_toolset\", \"mcp_server_name\": \"echo\"}],
    \"messages\": [{\"role\": \"user\", \"content\": \"call hello with name=tunnel\"}]
  }"
```